A `server_tool_use` block (`BetaServerToolUseBlockParam`) in the Claude API's beta Messages endpoint (POST `/v1/messages`) represents a call to a server tool. It has an `id` matching `^srvtoolu_[a-zA-Z0-9_]+$`, an `input` map, and a `name` limited to eight values: `advisor`, `web_search`, `web_fetch`, `code_execution`, `bash_code_execution`, `text_editor_code_execution`, `tool_search_tool_regex` and `tool_search_tool_bm25`. The `cache_control` and `caller` fields are optional.

```json
{"type": "server_tool_use", "id": "srvtoolu_01abc", "name": "web_search", "input": {}}
```